**Could Claude Opus 4.5 read a 120,000-word manuscript with its scanned illustrations and then draw me a cover?**

It can take the reading part but not the drawing. The context window of Claude Opus 4.5 is 200K tokens, which works out to roughly 150k words, so a manuscript of that length is under the rough limit on text alone. Images are accepted as input next to text, so the scans can go in as well. Output is text only, which rules out a drawn cover, though a written description of one is possible. A single response is capped at 64K tokens on the synchronous Messages API. Claude Opus 4.5 is deprecated and retires on January 22, 2027; its recommended replacement, Claude Opus 5.6, has a 1M-token context window.